"Does it matter where we call Claude from?" asks an architect at an e-learning authoring platform. The company wants to let clients pick who holds their safety data, and it hasn't yet chosen between AWS, Google Cloud and a direct integration.

Offering Enterprise Frontier Safeguards (EFS) to customers, which keeps safety data in a bucket held by you or the customer, is in beta on five platforms:

- Claude API
- Amazon Bedrock (bedrock-runtime)
- Claude Platform on AWS
- Claude Models on Google Cloud (Anthropic managed)
- Claude Models on Google Cloud (Google managed)

The choice changes the setup. Amazon Bedrock has a guide of its own for applying and setting up EFS. Claude Models on Google Cloud (Google managed) has setup steps for platforms that you follow in place of the standard ones. With a Business Associate Agreement, EFS is not currently available on either of those two.